A procurement manager is reviewing an outside consultancy's contract for a long code cleanup and asks whether any company has finished that kind of work early enough to stop needing the help. According to Anthropic's case study, Satispay did. The Italian payment network had a code update roadmap with goals set for an 18-month horizon. Working with Claude, the team completed those goals in 7 months. That pace was fast enough that an external consulting engagement brought in for the work was no longer needed. The case study presents the roadmap as the larger-scale version of another Satispay result, the upgrade of its core transaction service from Java 8 to Java 21 in under four days against a four-week estimate.